**Q: What happens in `k12-lesson-differentiation` when several OpenSciEd lessons match the search, and what gets pulled once the right one is picked?**

When the Learning Commons Knowledge Graph tool `find_curriculum_lessons` returns multiple candidates, Anthropic's skill tells Claude to echo their `fullOrdinalName` and `lessonName` back to the teacher and get confirmation before fetching materials. After that, Claude calls:

```
find_materials_for_lesson(lessonIdentifier)
```

Six things are extracted from the result: the anchoring phenomenon, the unit driving question, this lesson's investigative phenomenon or question, the lesson's position in the unit storyline, which science and engineering practices (SEPs) and crosscutting concepts (CCCs) are foregrounded, and any routines or activity structures that the lesson uses.